`/rename`, the Claude Code command for naming a session, was improved in version 2.1.70 (March 6, 2026) so that it worked while Claude was processing. Before that release, the command was silently queued when it was entered mid-task. Compaction, which summarizes a conversation through a summarizer request, was improved in the same version: images were preserved in that request, which allowed the prompt cache to be reused and made compaction faster and cheaper.